**Q: I've used uv for a while. It's failing to resolve tau2-bench for Python 3.13, but my interpreter is 3.12. Passing `--python 3.12` should sort that out, shouldn't it?**

No. The τ-bench setup guide of Anthropic's "Picking the Right Model" workshop warns against exactly that, because uv's universal lock still resolves for 3.13 whatever interpreter you pass.

tau2-bench declares `requires-python = ">=3.12,<3.14"`. Some transitive dependencies, such as `aws-sdk-bedrock-runtime`, have no 3.13 wheel, so uv's 3.13 resolution split fails even with 3.12 active. The guide's fix is to narrow that line in your local clone's `pyproject.toml`:

```toml
requires-python = ">=3.12,<3.13"
```

Then delete the stale `uv.lock` before running `uv sync` again, and leave the edit uncommitted, since it is a local workaround.